A software architect worries that adding AI to her company's product means throwing out the systems it already runs. Hostinger avoided that when it built Hostinger Horizons, its AI-powered website and app builder. According to Anthropic's case study, the Horizons architecture was not a whole new build. It is a hybrid that combines Claude's code generation with Hostinger's existing infrastructure. The work is split in two. Claude handles prompt interpretation, which means working out what the user is asking for, and generates the code for ready-to-launch website components. Hostinger's platform supplies the related services, such as hosting, domains and professional email. The architect can use this as an example of placing a model on top of services a company already operates.